**Our product lead must decide whether to ship a new Claude prompt, and I audited the eval behind that call. How do I choose which observations make the cut?**

Use the decision as your filter. Include the handful of findings that bear on whether the new prompt should ship, and drop the rest. A report that lists every way the eval departs from an ideal buries the few items your lead needs to see.

Suppose the noise floor, the half-width of the paired-difference 95% confidence interval, exceeds the improvement they would ship on. That belongs in the report, near the top, with the numbers. A deviation that has no bearing on the ship decision can stay out.